A florist's order desk runs on a spreadsheet macro that can post JSON to a URL and attach headers. The owner's nephew wants it to ask Claude for gift-card messages through the shop's AWS account, but the macro environment has no way to sign requests with AWS credentials.

Claude in Amazon Bedrock accepts a bearer token for this case. The token lets software call the `bedrock-mantle` endpoint without signing, and AWS's name for it is an Amazon Bedrock API key. The macro sends it in one of two headers:

```
x-api-key: <token>
```

```
Authorization: Bearer <token>
```

This is the least preferred of the three authentication paths, behind the recommended Bedrock service role and IAM assumed roles, since AWS recommends signing with temporary AWS credentials whenever possible. If the feature moves to software that can sign requests, one of the role-based paths fits better.